**My old Claude tool schema had `"required": ["title", "start", "end"]` plus optional attendees and recurrence. How do I express that as a decorated Python function?**

Use defaults. With `@beta_tool`, the Python SDK decorator for the beta tool runner, the three required inputs are plain `str` parameters, and the optional ones default to `None`. Finer details go in the docstring's `Args:` section, including the ISO 8601 time format and the `frequency` and `count` keys of `recurrence`.

```python
@beta_tool
def create_calendar_event(
    title: str,
    start: str,
    end: str,
    attendees: list[str] | None = None,
    recurrence: dict | None = None,
) -> str:
    """Create a calendar event with attendees and optional recurrence.

    Args:
        title: Event title.
        start: Start time in ISO 8601 format.
        end: End time in ISO 8601 format.
        attendees: Email addresses to invite.
        recurrence: Dict with 'frequency' (daily, weekly, monthly) and 'count'.
    """
    return json.dumps({"event_id": "evt_123", "status": "created", "title": title})
```